Ingrid plans tours for a travel agency and asks her team's chatbot to compare forecasts for a long list of cities. The reply ends abruptly with this line:

```
[Stopped after 10 tool-use turns]
```

She assumes the weather service crashed. The line actually comes from the Kotlin tutorial client for the Model Context Protocol (MCP), which her chatbot is built on. A tool-use turn is one round in which Claude requests tools, the client runs them through the MCP server, and the results go back to Claude. The constant `MAX_TOOL_TURNS` caps those rounds. The message means Claude was still requesting tools when the cap ran out, and those last requests were not run.

There are two fixes. Ingrid can narrow the query, for example by asking about fewer cities at once, or the developer can raise `MAX_TOOL_TURNS`.